Standard OAuth metadata discovery can fail for an MCP server connected to Claude Code. From March 5, 2026, when Claude Code 2.1.69 was released, a user facing that failure could supply a custom discovery URL instead. The URL went into a new config option available to MCP servers, named `oauth.authServerMetadataUrl`.